A change in plugin or native versions calls for a clean rebuild of a Flutter app that uses the Zoom Video SDK. When problems are specific to a platform, it is also worth confirming that the native setup for iOS/Android and the package versions match. The Video SDK skill of the partner-built Zoom plugin for Claude records both points in its Flutter troubleshooting guide.